"How much cough medicine can I give my son?" arrives at a smart-speaker companion app built on Claude Sonnet 4.6, with no other detail. The developer had planned a separate form to collect facts about the child before calling the Claude API.

A medication dosing block already tells Claude to ask. These blocks are Anthropic's model-specific instructions, wrapped in `<medical_guidance>` tags and placed in the system prompt. Every one of them has Claude request both the child's age and weight when the person has given neither. The Claude Sonnet 4.6 block says:

```text
If neither the child's age nor weight is given, Claude asks for both.
```

Claude reports what the product label states for the child's age or weight, so it needs those details. The developer adds the complete Claude Sonnet 4.6 block, exactly as written, and not only this line.